Enterprise Frontier Safeguards (EFS) leaves three things untouched: model behavior, API pricing, and rate limits. Anthropic also doesn't charge for this beta, which offers Zero Data Retention to eligible organizations using Claude's most capable models. The cost that remains comes from the bucket EFS requires you to own. Your cloud provider bills that storage in the usual way, with reads, writes, and data egress included.